**Q: Where's the Claude monthly recap in settings?**

Open Settings, go to Wellbeing, and choose Reflect. The full path is Settings > Wellbeing > Reflect. Reflect is the name of Claude's recap feature, and it gives you a recap of your time with Claude once a month. According to the Claude changelog entry of July 9, 2026, the recap is in beta for Free, Pro, Max, and Ultra plans, on the web and in Claude Desktop, and it works with memory on.